`usage.iterations` breaks down token usage by attempt in a Claude API response under server-side fallback, the beta that retries refused requests on another model. Entries carry `type`, `model`, `input_tokens`, `output_tokens`, `cache_read_input_tokens` and `cache_creation_input_tokens`. An attempt that runs server tools has more than one entry. This JSON entry describes an attempt on `claude-fable-5` that declined with no output:

```json
{
  "type": "message",
  "model": "claude-fable-5",
  "input_tokens": 535,
  "output_tokens": 0,
  "cache_read_input_tokens": 0,
  "cache_creation_input_tokens": 0
}
```